The `budget_tokens` parameter, which fixes a token budget for extended thinking in the Claude API, is being retired by model generation:

| Models | Status of `budget_tokens` |
|---|---|
| Opus 4.6, Sonnet 4.6 | Deprecated |
| Opus 4.7+, Sonnet 5+, Fable / Mythos 5/5.1/5.2 | Removed, 400 if sent |

On every model in the table, adaptive thinking (`{"type": "adaptive"}` as the `thinking` value) is the setting to use.